Knowing who else is working in a doc, and what they have commented on or changed, is part of collaborating in Claude. That visibility comes with being added to a shared doc artifact: anyone the user adds sees the other active people along with their comments and edits. The doc is made from a Claude chat, and the options for sharing it depend on the plan.